A warehouse-operations assistant needs to work with files, reach a third-party project tracker, and call a stock-lookup function that lives in the company's own application. The developer assumes these need three separate configuration mechanisms.

In Claude Managed Agents, all three are listed in the optional `tools` array passed to `agents.create()`. It holds up to 256 entries of three kinds: pre-built Claude Agent tools (`agent_toolset_20260401`), MCP tools (`mcp_toolset`), and custom client-side tools. The tracker fits the MCP kind, with its server connection declared in `mcp_servers`; the stock lookup fits the custom kind. The pre-built set looks like this in TypeScript, with web access tools switched off:

```ts
tools: [
  {
    type: "agent_toolset_20260401",
    default_config: { permission_policy: { type: "auto" } },
    configs: [
      { name: "web_fetch", enabled: false },
      { name: "web_search", enabled: false },
    ],
  },
],
```